A protein engineer has been designing small binding proteins on a workstation GPU, but her institute is moving its GPUs behind a shared job scheduler. She wonders whether the whole workflow has to be rebuilt.

Binder Gauntlet, a plugin in Anthropic's anthropics/life-sciences GitHub repository for designing and checking de novo miniprotein binders, covers this case with Route B. Route A runs the design loop on a single GPU. In Route B, Claude Code still holds the loop, and only one thing changes: each GPU step listed in `steps.md` becomes one batch job. The Claude Code session writes that job, submits it with `kubectl` on Kubernetes or `sbatch` on Slurm, waits for it to finish and reads back the result. The cluster README marks Route B as written down but not yet run on a customer's cluster.